Filing a ticket and waiting for a development team is a bottleneck that Anthropic expects to be removed as hands-on experts grow confident enough with agents to start solutions on their own. It also expects gains across whole organizations, with manual processes automated, experimental workflows easy to try, and fixes for problems that never merited engineering time. These forecasts are labeled "Domain experts implement solutions directly" and "Productivity gains extend across entire organizations" in the 2026 Agentic Coding Trends Report.